After a very long session between Claude and a historian working through archive transcripts, the conversation was condensed into a summary. Dmitri, who supports the research tool, finds that the usage line for this step shows only a few thousand tokens, although the conversation was enormous. He wonders whether the count is broken.

The count measures something different. In the Claude beta Messages API, a `compaction` entry in `usage.iterations` (the per-iteration token breakdown) reports the token usage of the compaction operation itself. That operation is the server-side request that summarizes the context being closed. The entry does not report the size of the context that was compacted away, and its counts can be much smaller: a compaction that closes a ~200k-token context can report only a few thousand tokens. Dmitri should label the figure as the tokens used by the summarizing request.